The local Microsoft 365 connector for Claude Desktop keeps the connection between the device and Microsoft. Anthropic offers it for the strictest residency requirements. It was described in Anthropic's June 22, 2026 announcement of the full Claude Desktop experience on AWS, Google Cloud, and Microsoft Foundry.